Preparing a note for the audit committee, a junior counsel sees that an automated comparison found the company's written policies consistent with a new rule. He would like to write that the company is compliant and move on.

That result from Reg Monitor, the Managed Agent template in Anthropic's claude-for-legal repository, cannot support the sentence. Its policy gap check, run for always-material items, compares new regulatory text against the team's policy library using heuristics. The README describes it as "a first pass, not a legal assessment of applicability."

The caution applies in both directions. An "aligned" result does not certify compliance. A "gap" is a lead for a lawyer to evaluate. Before anything goes to the committee, a lawyer has to decide whether the change requires action and who owns the response.